**Q: I'm a new study coordinator reading a draft made with Anthropic's clinical-trial-protocol skill. If someone comes in outside their visit window, that could be just a minor deviation, yes?**

Yes, on one condition: the out-of-window visit has to be clinically acceptable. The clinical-trial-protocol skill in the anthropics/healthcare repository lists "Visit conducted outside window (if clinically acceptable)" as an example of a minor protocol deviation. Its other example is a minor documentation error.

The underlying test is that a minor deviation does not affect safety, rights or data integrity. A departure that affects participant safety, rights or welfare, or that affects data integrity or study results, is classed as major instead. The skill's drafts are preliminary and do not constitute FDA or Institutional Review Board approval.